**Q: Sometimes the MCP server I call returns plain JSON and sometimes an event stream. Is it broken?**

That behavior is valid. In the Model Context Protocol (MCP) Streamable HTTP transport, revision 2026-07-28, a server that receives a JSON-RPC request MUST return one of two content types, and it chooses per request.

`Content-Type: application/json` means the body is a single JSON object. `Content-Type: text/event-stream` means the body is a Server-Sent Events (SSE) stream scoped to that one request, carrying request-related notifications followed by the final response.

Your client MUST support both forms. Read the `Content-Type` of each response and parse accordingly, even if earlier responses from the same server were all JSON.